A trip-planning app runs several subagents in one session, and the one handling hotels keeps producing odd results. Its developer wants to look at what that subagent alone did earlier, then watch it live.

Claude Managed Agents (beta) gives each subagent of a multiagent session its own event stream, known as a session thread, and offers two ways to read it:

```
GET /v1/sessions/{session_id}/threads/{thread_id}/events
GET /v1/sessions/{session_id}/threads/{thread_id}/stream
```

The first is ListThreadEvents, which returns the thread's past events as a paginated list and suits the look back. The second is StreamThreadEvents, which streams that one thread over SSE (server-sent events) and suits the live view. Both need the header `anthropic-beta: managed-agents-2026-04-01`. With the Python or TypeScript SDK, which adds that header itself, the calls are `client.beta.sessions.threads.events.list` and `client.beta.sessions.threads.events.stream`.